During a maintenance window, an orchard cooperative's developer plans to make the harvest-forecast agent receive each answer whole, because the relay in front of the model rejects incremental delivery and can't be changed. His draft plan flips the switch first and tidies up later.

Self-hosted Claude Managed Agents has that switch, `inference.gateway.streaming`, but it belongs at the end:

1. On the model gateway (the relay) and its proxies, raise read timeouts to match `limits.model_call_timeout`, which is 20 minutes by default.
2. If the server uses another provider, delete settings that `gateway` doesn't accept, such as `inference.model_fallback`, or the server won't start. Then switch to the `gateway` provider.
3. Set `inference.gateway.streaming` to `false` and apply the change.

Replies go unstreamed only on the `gateway` provider, and without streaming, short read timeouts can make long replies fail.